**External sharing setting for Claude artifacts (Team and Enterprise)**

External sharing is the owner-controlled setting that governs "Anyone with the link" sharing of Claude artifacts on Team and Enterprise plans. If an owner turns it off, existing "Anyone with the link" links stop working until it's turned back on. The exception is an artifact that an owner has allowed individually, whose link keeps working. Owners on these plans can also remove outside access to individual artifacts.